Ingrid teaches an evening programming course and demonstrates Claude Code, Anthropic's agentic coding tool, with Opus 4.5. A student asks why thinking is already on when nobody enabled it, and where it can be changed. Another has built up a long list of permission rules and cannot find the ones for a particular tool.

Claude Code 2.0.67 explains the first question: it enabled thinking mode by default for Opus 4.5. That release also moved thinking mode configuration to the `/config` command, which is where the first student should look.

For the second student, 2.0.67 added search to the `/permissions` command. After opening it, pressing the `/` key filters the rules by tool name.

```
/config
/permissions
```